An airport parking operator runs an agent that reconciles gate logs overnight. Its engineer is writing an alert for stalled runs and needs to know when a frozen request to the gate-log server will end without anyone stepping in.

The reconciler is a Claude Managed Agents self-hosted worker (beta) built on the Go SDK. The gate-log server is a wrapped MCP server, and the MCP client that calls it has no timeout. Under those conditions the Go backstop is the worker's tool call limit. It fires after 325 seconds, and the hung call becomes an error tool result at that point.

An alert set at two or three minutes would therefore trigger while the call is still hanging. The engineer can place the threshold past 325 seconds, or add a timeout to the MCP client so that the call doesn't depend on the worker's limit.